Getting Anthropic's healthcare skills and their connected MCP servers takes two slash commands, run one after the other:

```bash
/plugin marketplace add anthropics/healthcare
/plugin install healthcare@healthcare
```

The marketplace line comes first and points at the anthropics/healthcare GitHub repository. The install line follows and names `healthcare@healthcare`. What these two commands put in place is the Claude for Healthcare plugin, the single bundle for healthcare work.